**A document block in my tool result was rejected**

*I've got a tool that retrieves reports, and I put the file in the `tool_result` as a document block. I figured a script in a sandbox could take any format. What's allowed?*

Only text. When a `tool_result` answers a programmatic call, meaning one made by Claude's code inside the code execution container on the Claude API (tool version `code_execution_20260120` or later), its `content` has two permitted forms: a plain string, or `text` blocks. Document blocks, image blocks and every other content block type are rejected. Have the tool return the report's information as text, for example:

```json
{
  "type": "tool_result",
  "tool_use_id": "toolu_abc123",
  "content": "[{\"customer_id\": \"C1\", \"revenue\": 45000, \"orders\": 23}]"
}
```